**Summary written, job unfinished: sending the outcome and counting tokens**

Threshold compaction (`compact_20260112`) can happen in the middle of a slow job. You can still deliver the job's progress and final output afterward as usual, with a summarized block or with a `null` one, provided the messages before the block remain in the request. When you measure that request, the total includes calls that Claude continues to receive after the summary and the short text the API attaches to results. Both behaviors are part of async tools on the Claude Messages API, the second through token counting.